`ProbeUnderVerifyPrefix` gives the role `anthropic-efs-${RoleDigest}-verify` (RoleDigest is the 20-character value in a stack's role names) its test-object rights on an Enterprise Frontier Safeguards (EFS) customer-held Amazon S3 bucket:

```yaml
- Sid: ProbeUnderVerifyPrefix
  Effect: Allow
  Action: ["s3:PutObject", "s3:GetObject", "s3:GetObjectVersion", "s3:DeleteObject", "s3:DeleteObjectVersion"]
```

These actions work only under `verify/*` and `safeguards-data/verify/*`. Anthropic uses the role for the Claude Console's "Test setup" and for later checks, during which it also reads the bucket configuration.